A DevOps engineer skips ahead to the tutorial about watching repositories and build pipelines. His API key is already in place, and he wants to know what else has to be ready before he opens the notebook.

Recipe 02 of the Claude Agent SDK cookbook in Anthropic's claude-cookbooks repository, the Observability Agent, has two extra requirements. The first is a GitHub Personal Access Token. He selects a "Fine-grained" token and keeps the default options, which means public repos and no account permissions, then adds it to his `.env` file:

```
GITHUB_TOKEN="<token>"
```

The second requirement is Docker, which has to be running on his machine. The setup instructions list this step for people who plan to work through recipe 02, which connects an agent to GitHub through the Model Context Protocol (MCP).